**Q: Can a physical button on my device approve or reject a tool call Claude is asking about? What do I send?**

It can, through the Hardware Buddy BLE Protocol of the Claude desktop apps. The heartbeat snapshot, the state message the desktop sends, includes a `prompt` object only when a permission decision is needed:

```json
{ "prompt": { "id": "req_abc123", "tool": "Bash", "hint": "rm -rf /tmp/foo" } }
```

While `prompt` is present, your device can reply with one of these lines:

```json
{"cmd":"permission","id":"req_abc123","decision":"once"}
{"cmd":"permission","id":"req_abc123","decision":"deny"}
```

The `id` you send must match `prompt.id` exactly. The desktop forwards the decision to the session manager, where `"once"` approves the tool call and `"deny"` rejects it.